A ceramicist who sells mugs online wants her work on Pinterest, but writing titles and descriptions for each photo eats into her studio time. She also worries about a tool posting something under her name that she never saw.

MakeBox for Pinterest, a plugin listed in the Claude marketplace, addresses both concerns. It creates, publishes and schedules Pinterest Pins from Claude. A Pin can be an image, a carousel or a video, and each comes with an SEO title, a description and alt text. On the second concern, the plugin's listing states: "You approve every Pin." The ceramicist would add the plugin with the listing's "Add to Claude" link, work on her Pins in the conversation, and approve each one before it is published or scheduled.